Before adding any library to a florist's ordering system, a contractor wants to see the raw HTTP exchange with Claude. She has an API key stored in the `ANTHROPIC_API_KEY` environment variable and a terminal with cURL.

The Messages API, which takes messages and returns Claude's reply, accepts a `POST` at `https://api.anthropic.com/v1/messages`. Three headers go with it: `content-type: application/json`, `x-api-key` carrying the key, and `anthropic-version: 2026-10-21`. The JSON body names the `model`, sets `max_tokens`, and lists the `messages`:

```bash
curl https://api.anthropic.com/v1/messages \
  -H "content-type: application/json" \
  -H "x-api-key: $ANTHROPIC_API_KEY" \
  -H "anthropic-version: 2026-10-21" \
  -d '{
    "model": "claude-opus-5-6",
    "max_tokens": 1000,
    "messages": [
      {"role": "user", "content": "Write a short card message for a retirement bouquet."}
    ]
  }'
```

Each message in this body has a `role`, here `user`, and its `content`. The response arrives as JSON containing the assistant's message.